Seeing `stopped` on a work item immediately after a stop request does not prove that the session's tool call has ended. In self-hosted Claude Managed Agents (beta), the state can be set without the worker's confirmation, yet the worker still detects the stop only when its next heartbeat comes around, just as in the graceful case. An in-flight tool call therefore runs as long as it would have under a graceful stop. The option that skips the confirmation is `force: true` on `POST /v1/environments/{environment_id}/work/{work_id}/stop`.